**Q: Our FHIR endpoint sends 400 whenever a request is bad in any way, whether it's a missing field, an unrecognized status value or a stale ETag. That's the normal approach, isn't it?**

Not according to the `fhir-developer-skill` in Anthropic's anthropics/healthcare repository, which assigns `400 Bad Request` to malformed JSON or a wrong resourceType. The cases you list each get a different code. Missing required fields, invalid enum values (values outside a field's value set) and business rule violations return `422 Unprocessable Entity`. When the ETag sent in an If-Match header does not match, the response is `412 Precondition Failed`, and the skill marks this one with "NOT 400!". A request for a resource that doesn't exist returns `404 Not Found`.